The ticket controller of a PHP help-desk product handles each incoming support request in two steps: it defines a Claude assistant, then starts work with it. A code reviewer asks why the definition is rebuilt on every web request.

The reviewer has a point. In Claude Managed Agents (beta, under `$client->beta` in the Anthropic PHP SDK), an agent is a persistent object holding the model, system prompt and tools. In production, `$client->beta->agents->create` belongs in setup and stays out of the request path. The controller should only call `$client->beta->sessions->create`, which starts a run, with an agent ID stored earlier.

Creating agents from PHP still has a place: it is meant for cases where agents must be provisioned programmatically. Even then the call runs during setup. Otherwise, the recommended route is version-controlled definition files synced with the `ant apply` command-line tool.